Flight logs from a drone-survey company pile up in a folder on the developer's server, and she wants an agent to flag routes with weak battery performance. Her first idea was to copy rows into the prompt a few hundred at a time.

Claude Managed Agents (beta, header `managed-agents-2026-04-01`) has a two-step route for this. The log is first uploaded through the Files API, which returns a file ID. That ID is then mounted in the session's sandbox, where the agent reads and processes files, as a resource of type `file`. In Python, the resource entry looks like this:

```python
{"type": "file", "file_id": file.id, "mount_path": "/data.csv"}
```

Both steps are needed: the upload stores the file, and the mount puts it in the sandbox. Amazon Bedrock is the exception, since sessions there get files without the Files API.